Beta headers on Claude Platform give access to experimental features and new model capabilities before they become part of the standard API. One example is `managed-agents-2026-04-01`, which applies to Managed Agents. A developer needs that header to use web domain restrictions, the `allowed_domains` and `blocked_domains` lists for `web_search` and `web_fetch`, through Managed Agents.